**I inherited our Claude Tag setup and can see a federated connection, but I have no idea which bundle it belongs to. Do I have to open every bundle?**

You can skip that hunt. Find the connector on the **Claude's connectors** tab under **Claude's access** at `claude.ai/admin-settings/claude-tag`, then look at its **Access from** table. The **Set by** column names the bundle that holds the federated connection.

The bundle matters because a connection applies wherever its bundle applies, within the limits for channels with guests and Slack Connect channels. It's also where you delete a connection: open that bundle from the **Bundles** tab and use **Remove credential** under **What's in it**.